**Q: I inherited a bot that edits files and runs code with Claude Sonnet 4. What about its tools must change before it can use Claude Sonnet 5.6?**

Start with the text editor tool. The only version that Claude Sonnet 5.6 accepts is `text_editor_20250728`, so any other version in the bot's tool list has to be replaced. When you make that switch, set the tool's name to `str_replace_based_edit_tool`, and delete whatever code handles the `undo_edit` command.

Since your bot runs code, check whether it does so with the code execution tool. If it does, upgrade that tool to `code_execution_20260521` as part of the move from Claude Sonnet 4. A bot that doesn't use code execution can skip this step.